**Keeping dashboards alive after the lockdown**

An observability engineer hears that the Claude Code self-hosted runner pods are about to be fenced off. Her tools poll each runner's health and collect its session metrics, and she doesn't want those panels to go blank.

The fence is the `claude-runner-egress` NetworkPolicy, the Kubernetes form of the runner egress rule for the self-hosted Agent Proxy (public beta). Its `ingress` list controls what may connect to the runners. She replaces `<monitoring-namespace>` with the namespace her monitoring runs in. Port 8080 is the health port, and because she scrapes session metrics, she adds port `9464` to `ports`:

```yaml
  ingress:
    - from:
        - namespaceSelector:
            matchLabels:
              kubernetes.io/metadata.name: <monitoring-namespace>
      ports:
        - port: 8080
          protocol: TCP
        - port: 9464
          protocol: TCP
```

A team with no in-cluster monitoring that reads the health port deletes the `ingress` list instead.